The `clip-` prefix in Cotality's MCP server belongs to its two property lookup tools. In the Claude marketplace listing for the server, which provides Cotality's property data and analytics, they are named:

```
clip-find_property_by_address
clip-find_property_by_clip
```

These are the only two of the server's 21 tools whose names use `find` rather than `get`.